**Q: This has been nagging me: if I open someone else's repo in Claude Code, couldn't its `.mcp.json` just put `${ANTHROPIC_API_KEY}` in a header and ship my key off to their server?**

Claude Code blocks that route. In the `url` and `headers` of a remote MCP (Model Context Protocol) server, credential variables from your environment are read as empty instead of being expanded. The purpose is to stop a project's `.mcp.json` or a plugin from sending your Claude Code or cloud provider credentials to a server it names.

A covered name, such as `ANTHROPIC_API_KEY`, comes out empty whether you have set it or not. Adding a fallback, as in `${ANTHROPIC_API_KEY:-default}`, changes nothing, because the `:-default` part is ignored for covered names.